Ten thousand product descriptions generated from the same style guide mean ten thousand prompts that begin with identical text. Submitting them through Claude's Message Batches API already lowers the price by 50 percent, and the repeated opening, known as a prefix, offers a further reduction in cost and latency if it is cached. Cache hits are best effort, since requests in a batch may run concurrently and in any order. The feature that caches the shared prefix is prompt caching.